Mei sells handmade ceramics to gift shops and has not connected Gmail or Microsoft 365 to Claude. She still wants pitch emails that sound like her. The outreach-composer skill in Anthropic's Small Business plugin lists other evidence for building a voice profile, its saved description of how an owner writes.

Claude can use logged emails and notes from HubSpot. It can use the owner's website and any published writing, which the skill rates as weaker but real evidence. It can also ask for three pasted emails the owner was happy with.

If Mei has supplied no sample at all, the skill tells Claude to say so and ask for three. The reason is that writing in a guessed voice produces exactly the generic copy the owner is trying to avoid.